**How to place an order with the Scalable Capital plugin for Claude**

The Scalable Capital plugin in the Claude marketplace supports buying and selling through a sequence in which the user agrees to each order twice.

1. **Authorise the connection.** The plugin's listing says that Agentic Investing connects your Scalable account to Claude once you have authorised it. Claude can then view account information and place orders.
2. **Research the security if you want to.** The plugin's tools for securities include `get_security_quote`, `get_security_chart` and `get_security_news`. For watching the market, it has `add_watchlist_item` and `create_price_alert`.
3. **Prepare the order.** Supported buy and sell orders are prepared with a complete preview and the required acknowledgements.
4. **Confirm in chat.** Every order needs your confirmation in the conversation.
5. **Approve on your phone.** You also approve each order in the Scalable App.

Three listed tools relate to orders: `list_order_venues`, `get_trade_request_status` and `cancel_order`.

Read the warnings before you start. The listing states: "AI makes mistakes." It adds that Scalable Capital neither reviews nor monitors Claude and that it does not provide investment advice. Claude's responses and actions fall exclusively under Anthropic's terms, according to the listing, which ends its notice with the sentence "You bear the risks of investing."